Small logos started appearing next to the links that Claude cites, and a network engineer at a publishing house wanted to know where they came from and how to remove them.

Claude Desktop v20.10192.0 (2026-12-29) changed web search results and sources in third-party (3P) deployments to show each site's icon. The app got the icon from Google by the site's main domain. The setting that turned the icons off was `disableNonessentialServices`. It was broader than icons alone: it also turned off connectors' widgets and other services. Before using `disableNonessentialServices` only to remove the logos, the engineer should ask whether editors rely on widgets from their connectors, since those would go away as well.